**Q: My sessions shouldn't be able to touch each other's work. Which self-hosted sandbox demos in claude-quickstarts keep the environment key away from the agent?**

Avoid `cloudflare-containers/`, which passes the environment key into every container where the agent can read it, and that key can claim any session's work in the environment. Five sibling demos under `managed-agents/self-hosted-sandboxes/` in anthropics/claude-quickstarts handle this differently. The `cloudflare-worker/` demo keeps the environment key out of anything the agent can read. The `modal/`, `daytona/`, `vercel/` and `docker-memory/` demos give each sandbox a per-session token in place of the environment key.